**The BREAKING: prefix and MIGRATION NOTES**

In the sample changelog comment of the plugin-dev command-development skill, which teaches how to write Claude Code slash commands, `BREAKING:` is the prefix placed on breaking changes. A separate MIGRATION NOTES block prints the old invocation next to the new one and names what replaces a removed flag. The command and flags in the sample are placeholders:

```markdown
  v2.0.0 (2025-01-01):
    - BREAKING: Changed argument order
    - BREAKING: Removed deprecated --old-flag

MIGRATION NOTES:
  From v1.x to v2.0:
    Old: /command arg1 arg2 --old-flag
    New: /command arg2 arg1

  The --old-flag is removed. Use --new-flag instead.
```